An agent in the `engineering-workflow` example plugin, from the create-cowork-plugin skill in Anthropic's knowledge-work-plugins repository, is a Markdown file in the `agents/` folder. The file opens with frontmatter, a metadata block between `---` lines, containing `name`, `description`, `model`, `color` and `tools`. The body text after the closing `---` holds the agent's instructions. A shortened view of `agents/ticket-analyzer.md`, with the description's example blocks and most of the body removed:

```markdown
---
name: ticket-analyzer
description: Use this agent when the user needs to analyze tickets, triage incoming issues, or prioritize a backlog.

model: inherit
color: cyan
tools: ["Read", "Grep"]
---

You are a ticket analysis specialist. Analyze tickets for priority, effort, and dependencies.
```